1Password for Claude, once an Owner enables it for a Team or Enterprise organization, becomes discoverable to eligible users: they see the options for connecting 1Password in Claude, such as the Claude Desktop banner and the in-chat prompt. Enabling the beta does not install anything for them. Each user still installs and sets up the required apps and extensions on their own.